**Q: Cowork-linked computer: unlinked by the Claude Enterprise sign-out endpoint, yes or no?**

No. A computer linked to Cowork is still linked after `POST /v1/organizations/users/{user_id}/sign_out`, the beta Admin API request that signs a member out of Claude.

It's easy to confuse this with trusted devices, which are the browsers, computers and phones a person registered as trusted for sensitive actions. Those registrations do end, along with the person's sign-in sessions and the OAuth tokens issued for your organization. The Cowork link is on the list of things the request leaves alone, next to API keys and Claude Code cloud sessions.